A developer who wants to earn money from a dataset, model, tool, service, endpoint, API or agent-facing resource has several payment mechanisms to consider, among them x402, HTTP 402, Gateway Nanopayments and pay-per-call payments in Circle USDC. The Circle Skills plugin, listed in the Claude marketplace on claude.com, covers these in a skill written for that monetization case. That skill is called accept-agent-payments.